To quiet a dependency conflict, the maintainer of a car-wash appointment reminder service forced an old release of his JSON library in Gradle. The build passed. At runtime, the part that asks Claude to word the reminder texts threw an exception.

His override is the cause to check first. The Anthropic Java SDK uses Jackson for JSON serialization and deserialization, and it throws an exception when it detects an incompatible Jackson version at runtime. Replacing the default version in a Maven or Gradle config is one way to end up there. The SDK depends on Jackson 2.19.4 by default and is compatible with 2.13.4 or higher, so he can drop the override or raise it into that range.

Clearing the check doesn't rule out every problem. Older Jackson versions have bugs that can affect the SDK. It works around only some of them and expects users to upgrade Jackson for the rest.